Priya, a platform engineer, is writing a Go audit tool for her organization. For each group of settings it must report the plugins, code repositories, credentials, domains and targets attached, and she has been guessing URL paths by hand.

The Anthropic Go SDK (anthropic-sdk-go) covers this with its beta Claude Tag bundle resources. A bundle is an organization-level Claude Tag object identified by a bundle ID, and five sub-resources sit under `client.Beta.Organization.ClaudeTag.Bundles`:

- `Plugins`
- `Repositories`
- `Credentials`
- `Domains`
- `Targets`

Each one matches an item on her report. All five call endpoints below `/v1/organizations/claude_tag/bundles/{bundle_id}/`, ending in `plugins`, `repositories`, `credentials`, `domains` or `targets`. Priya can drop her guessed paths and call, for example, `client.Beta.Organization.ClaudeTag.Bundles.Domains.List` or `client.Beta.Organization.ClaudeTag.Bundles.Plugins.Get` with the bundle's ID.